If Stripe access in Claude Tag should cover only some channels, the time to deal with that is before saving. Review where a new connector applies first, because saving takes effect right away across all workspaces and channels. This behavior holds for the first credential that an admin adds for a service, Stripe included, from the tab named **Claude's connectors**.